**Enterprise admin here. How do I stop people from using a particular model in Cowork and in unified Claude conversations?**

Open Organization settings > Models at claude.ai/admin-settings/models and disable the model. Doing so sets an organization model restriction, which is how an Enterprise plan keeps a model out of Cowork (the agentic-work tab in the Claude Desktop app) and out of conversations in the new unified Claude experience. Check the Auto option too. If your page shows a setting for Auto and you switch it on, members who get Auto can still use disabled models that Auto covers in Chat and Cowork.